**Getting a token to `/var/run/secrets/anthropic.com/token` in an EKS pod**

For Claude API Workload Identity Federation on EKS, the Anthropic SDK reads its identity token from the file named by `ANTHROPIC_IDENTITY_TOKEN_FILE`, set here to `/var/run/secrets/anthropic.com/token`. The directory comes from a read-only mount in the container:

```yaml
volumeMounts:
  - name: anthropic-token
    mountPath: /var/run/secrets/anthropic.com
    readOnly: true
```

The file comes from the Pod spec, which sets `serviceAccountName` and requests a 600-second Anthropic-audience token:

```yaml
serviceAccountName: inference-worker
volumes:
  - name: anthropic-token
    projected:
      sources:
        - serviceAccountToken:
            audience: https://api.anthropic.com
            expirationSeconds: 600
            path: token
```

The element that creates the token is the `projected` volume's `serviceAccountToken` source.